The Courtroom5 plugin for Claude has three tools: `case_intake_assessment`, `deadline_calculator` and `next_step_guidance`. Its Claude marketplace listing calls all three jurisdiction-aware and says that they cover serious civil matters across all 50 US states. Courtroom5 offers them as part of its civil legal guidance for self-represented litigants, meaning people who appear in court without an attorney.